# Why a Python Agent SDK `query()` picks up Claude Code settings

A `query()` call in the Python Agent SDK may apply configuration that the application never passed in code, such as values from `~/.claude/settings.json`, `.claude/settings.json` or `.claude/settings.local.json`. That is the default behavior: the SDK loads the user, project and local files just as the Claude Code CLI does, whenever the `setting_sources` option of `ClaudeAgentOptions` has not been set. Applications that set the `skills` option should not count on this, because `setting_sources` then has a different default.